**Setting up undoable file edits in TypeScript (Claude Agent SDK)**

A TypeScript agent that can roll files back needs its changes tracked and its restore points visible, and it can also skip edit prompts. Three options passed to `query()` from `@anthropic-ai/claude-agent-sdk` cover this, and the one that turns on file checkpointing is `enableFileCheckpointing: true`.

```typescript
const response = query({
  prompt: "Refactor the authentication module",
  options: {
    enableFileCheckpointing: true,
    permissionMode: "acceptEdits" as const,
    extraArgs: { "replay-user-messages": null }
  }
});
```

Rewinding affects file content only, so creating, moving or deleting directories is not undone. Edits by subagents aren't tracked, except for a foreground skill with `context: fork`.